**Decision guide: `ant apply` fails in the copilot-kit-ag-ui quickstart**

In the finance assistant quickstart at `managed-agents/copilot-kit-ag-ui` (anthropics/claude-quickstarts), the `ant` CLI provisions the Claude Managed Agent and its cloud environment:

```sh
ant apply --yes agents environments
```

When this step does not succeed, work through these questions.

**Is the API key stored only in a `.env` file?** The command will not see it, because `ant apply` does not read `.env`. Export `ANTHROPIC_API_KEY` in the shell or sign in with `ant auth login`.

**Did it return 403 or 404?** Either status points to the organization. The org lacks access to the Managed Agents beta, or its data retention policy makes the model unavailable. Check both possibilities.

**Did it return 409 on the environment?** The name is taken: an environment called `quickstart-copilot-kit-financial-assistant-env` is already present in the workspace. Open `environments/financial-assistant.yaml` and change its `name` field.

**Did it print `refusing to apply`?** A resource was changed or archived in the Console. A `--force` flag exists, but the quickstart's CLAUDE.md directs Claude Code to show the user the reason first, before reaching for that flag.

| Symptom | Cause | Response |
| --- | --- | --- |
| 403 or 404 | No beta access, or model unavailable under the retention policy | Check the org's access and policy |
| 409 on the environment | Environment name already exists | Change `name` in the YAML file |
| `refusing to apply` | Resource changed or archived in the Console | Show the reason before `--force` |